**On-call runbook: watching and stopping a running Claude message batch**

This runbook is for the engineer who inherits a batch in progress. A batch is a group of Messages API requests submitted together to the Claude Message Batches API and processed asynchronously. The commands use the TypeScript SDK, where `client` is an `Anthropic` client and `messageBatch` is the object returned when the batch was created.

**Decide whether the wait is normal.** Most batches finish within 1 hour, but the maximum is 24 hours. Three hours of processing is slower than usual and still inside the limit.

**Check the state.** Call `retrieve` repeatedly, pausing between calls (60 seconds is a reasonable example), and stop once `processing_status` equals `"ended"`:

```typescript
let batch;
while (true) {
  batch = await client.messages.batches.retrieve(messageBatch.id);
  if (batch.processing_status === "ended") break;
  console.log(`Still processing: ${batch.request_counts.processing}`);
  await new Promise((resolve) => setTimeout(resolve, 60_000));
}
console.log(batch.request_counts.succeeded, batch.request_counts.errored);
```

**Read the counters.** Every retrieved batch includes `request_counts`. During the wait, `request_counts.processing` is the number to log for progress. After the loop exits, `request_counts.succeeded` and `request_counts.errored` summarize the outcome and belong in the handover note.

**Stop the batch if it should not have been sent.** When a batch went out with the wrong prompt, for instance, cancel it by ID:

```typescript
const cancelled = await client.messages.batches.cancel(messageBatch.id);
console.log(cancelled.processing_status); // "canceling"
```

The object that `cancel` returns reports `"canceling"`, spelled with one l, so any alert or dashboard filter has to match that exact string.